**I assumed that with a Claude Code gateway the whole team shares one API key. How would it tell who used what?**

The team doesn't share one key. A gateway (the proxy your organization runs between Claude Code and a model provider) involves two separate kinds of credential. Each developer has an individual developer credential, which is either issued by the gateway or obtained through a company sign-in. It authenticates that person to the gateway and identifies them in usage tracking, which is how usage gets attributed. The second kind is the provider credential. The gateway keeps that one and uses it when calling your organization's provider account, so developers don't hold it.